**The `succeeded` result type and batch refusals**

`succeeded` is a result type for requests in a Claude API batch, and it includes requests that Claude refused. A result marked `succeeded` therefore doesn't guarantee an answer. To separate refusals from real answers, code should read `stop_reason` on every succeeded result and pick out those with this value:

```json
{
  "stop_reason": "refusal"
}
```

The refused requests can then be collected and sent again.